The author of a crossword-hint agent assumed that conversations evaporate soon after they finish. She wrote a job that races to copy each exchange into her own database within minutes, and it pages her whenever it runs late.

That race is unnecessary on Claude Managed Agents (beta, header `managed-agents-2026-04-01`). A session, which her app creates through `/v1/sessions` to run the agent, is a stateful resource. Its transcript persists until the developer deletes it, and the platform does not clear it automatically. A copy job that runs a day late still finds the transcript in place.

The same rule gives her a different chore: when she wants old puzzle conversations gone, deleting them is her job. This statefulness goes with the product's data handling status, under which Managed Agents is not eligible for zero data retention (ZDR), except for self-hosted Managed Agents under Legacy ZDR.